**Code review: MCP tools for a Go tool runner**

This pull request loads tools from an MCP server for the beta tool runner in the Claude API's Go SDK, the helper that automates the tool use loop. The submitted code lives in a loader function that returns before the runner starts:

```go
mcpClient := mcpsdk.NewClient(&mcpsdk.Implementation{Name: "my-app", Version: "1.0.0"}, nil)
session, err := mcpClient.Connect(ctx, &mcpsdk.CommandTransport{Command: exec.Command("mcp-server")}, nil)
if err != nil { log.Fatal(err) }
defer session.Close()
```

**The connection is fine.** `mcpsdk` is the alias for `github.com/modelcontextprotocol/go-sdk/mcp`. `NewClient` creates the client, and `Connect` opens the session over a command transport.

**The close comes too early.** A deferred call fires when the loader returns, but the MCP session must stay open until the runner is done. Move the connection and `defer session.Close()` into the function that runs the runner.

**Drop the plan for hand-written conversion.** The description proposes translating MCP schemas and results manually. The SDK does that work. Run `go get github.com/anthropics/anthropic-sdk-go/v2/mcp` first, then convert each tool and pass the slice on, with `params` holding the message parameters:

```go
var tools []anthropic.BetaTool
for mcpTool, err := range session.Tools(ctx, nil) {
    if err != nil { log.Fatal(err) }
    tool, err := mcp.NewBetaTool(mcpTool, session)
    if err != nil { log.Fatal(err) }
    tools = append(tools, tool)
}
runner := client.Beta.Messages.NewToolRunner(tools, anthropic.BetaToolRunnerParams{BetaMessageNewParams: params, MaxIterations: 5})
```

**One note for later.** The roadmap mentions hosting this server remotely. Once the Claude API can reach it, evaluate the MCP Connector as an alternative to converting tools with the `mcp` package.